**Fallback billing for Claude Fable 5**

Fallback billing covers what is charged when a safety classifier blocks a Claude Fable 5 request and it is retried on Opus 4.8. Some requests blocked before any output are billed. A cached prompt prefix carried over to the fallback request is charged at the reduced cache-read rate, not as a new cache write. Without server-side fallback, that lower rate requires a fallback credit token. The Anthropic SDK's fallback middleware redeems the token automatically.